The continuation prompt is the user message that asks a Claude 4.6 or later model to finish a Messages API response whose stream was interrupted. A sample wording is:

```text
Your previous response was interrupted and ended with [previous_response]. Continue from where you left off.
```

The placeholder `[previous_response]` stands for the partial response saved before the error occurred. This text is sent in a new API request, and the rest of the response is then streamed.